**Why the first message after a break costs more in a Claude project**

A person who reopens a Claude project after a long time away will find that their first message counts the project's content in full against usage limits. During active work, the same documents weighed less each time they were referenced. The reason is that uploaded project documents are held in a cache, and reused portions count less than new content only while they remain there. Inactivity causes the cache to expire. This mechanism is the caching that Claude projects provide.